**When I rebuild the conversation for the next request, can I strip the `thinking` blocks? I'm on Claude Sonnet 5.5 with `between_tools`, so they can't matter.**

Don't strip or edit them. Send those blocks back unchanged, together with the rest of the turn.

The setting `"thinking": {"type": "between_tools"}` means that Claude Sonnet 5.5 doesn't think before it responds. It still writes short notes between its tool calls. The Claude API calls these notes progress updates and delivers them as `thinking` blocks that contain summary text. Seeing `thinking` blocks under `between_tools` is therefore expected, and your code that handles responses and rebuilds history should pass them through as they arrived.